`chat_messages[].generated_files[].id` is a field in the response of `GET /v1/compliance/apps/chats/{claude_chat_id}/messages`, an endpoint of the Claude API's Compliance API. Each value in it is a generated-file id, identifying a file the assistant created via tool use. That value is what you pass as `claude_gen_file_id` to `GET /v1/compliance/apps/chats/generated-files/{claude_gen_file_id}/content` to download the file's binary content.